After a month of running an hourly price-monitoring job for an online bike shop, a developer finds hundreds of near-identical agent configurations in her account, and every run starts slower than it should. Her cron script calls `agents.create()` on its first lines. In Claude Managed Agents this is an anti-pattern, whether the call sits at the top of every script run or in a function invoked per request or per cron tick. It accumulates orphaned agent objects, pays create latency on every invocation, and defeats the versioning model, since an agent is meant to be one persisted, versioned configuration updated in place. The fix is to hoist `agents.create()` into one-time setup and persist the agent ID in config, env or a database. The hourly job then reads that ID and calls only `sessions.create()`.